**Q: Where's the setting for when Claude loads my connectors' tools?**

Open **Settings > Capabilities** (claude.ai/settings/capabilities) on claude.ai or in the Claude desktop app, and use the **Connectors in new chats** menu. It offers two options: **Only when a chat needs them** and **At the start of every chat**. Connector tools are the actions Claude can take in a connected service, such as searching a calendar, and this menu sets when you'd like Claude to load them. Changing it is optional. You can leave **Connectors in new chats** on its default.